**Q: Honest question from a non-engineer running a pilot: why did Claude Sonnet 5.5 start assembling a whole slide presentation when I gave it our survey results and a vague prompt? I just wanted suggestions for what to do with them.**

A vague prompt leaves the model to decide what you want. Given an open-ended request, such as "show me what you can do with this," Claude Sonnet 5.5 can begin building a presentation, a report, or a video instead of listing ideas. One fix is to state in the message that you want ideas or a plan first. The other is to have your developer add this to the system prompt, the standing instructions sent to the model:

```text
When the user asks for ideas, options, or a plan, give them that and stop. Don't start building or changing anything until they say to go ahead.
```